An agent that compiles background briefs for podcast hosts relies on server tools, the tools that run on the Claude API's side during a request. After a refusal, the agent retries on another model with a fallback credit token. One afternoon the API rejects that token. The developer's first idea is to catch the error and restart the whole request from the beginning.

A rejected credit token is a case to plan for, and Claude Platform has a recovery pattern for it: step down through simpler retries. When the retry with the token is rejected, the agent's code moves to a simpler retry, and then to a simpler one if needed.

One constraint applies throughout: server tools must not run twice. The developer should check the restart idea, and every step of the sequence, against that rule.